**Q: What's the access situation for Claude Mythos on `bedrock-mantle`? Open, closed, something between?**

Something between. Amazon Bedrock's `bedrock-mantle` endpoint, which serves Claude through the Messages API, carries two Mythos models: Claude Mythos 5.1 (`anthropic.claude-mythos-5-1`) and Claude Mythos 5 (`anthropic.claude-mythos-5`). Both have limited availability, and the access status for each reads "Active (verification required)" rather than Open. So they aren't among the models that every Bedrock customer can use, unlike Claude Fable 5.1 and Claude Fable 5, which are Open. Details on the limited availability are at `https://support.claude.com/articles/14604842`. Claude Mythos 5.2 is a separate case: Bedrock serves it only on the `bedrock-runtime` endpoint.